A backend engineer inherits a subscription service that an agent wrote and cannot find any single place showing which statuses an account can move between. She wonders how else the work could have been arranged. Datadog's Temper, a deterministic kernel that reads agent-written specifications, takes a different route.

According to Sesh Nalla, VP of engineering at Datadog, Temper makes an application's state machine, its states and the transitions between them, explicit. "The agent produces a precise description, not arbitrary code," he says. "The compilation step is outside the LLM, the same way you hand Rust code to the Rust compiler."

The division of labor is the point. The large language model (LLM) writes the description, and the kernel verifies it and deploys the running system it describes. With that arrangement, the statuses the engineer was hunting for would be stated in the specification.